**How JAKALA's hybrid agent model changed the tempo of campaign work**

JAKALA is a data and AI company headquartered in Milan. Its Activation business runs media, campaign, and engagement delivery for global clients. On major accounts it operates a hybrid agent model: specialized Performance Agents built on the Claude Agent SDK reason over a client's advertising data, flag anomalies, and propose actions, while a human pod reviews, approves, and executes.

The clearest effect reported in Anthropic's JAKALA case study concerns speed. A complete optimization loop on a complex multi-channel account once meant pulling data from 8 to 12 systems, consolidating it by hand, running scenarios, building a deck, and presenting it. That cycle took 5 to 7 working days. On accounts running the hybrid model, it compressed to under 24 hours.

Senior staff spent their hours differently as well. Roughly 70 percent of the senior time that had gone to data assembly, reporting, and status documentation moved to strategic and advisory work.

Amedeo Guffanti, Global Managing Director of JAKALA's Activation Business Line, described what this does to a meeting with a client's chief marketing officer. "The conversation with a CMO is no longer 'when will we have the analysis?'" he said. "It is 'the analysis is here, what do we want to do?'"

A client noticed the change of pace too. One luxury-cruise account called the new dynamic "the feeling that our agency suddenly has the same operational tempo as our revenue management team."